Recurring work like a monthly board update or a Monday status deck usually has a fixed format and a set of checks. In Claude you don't need to restate them with each request for the artifact. Record them once as instructions for that particular kind of work, and Claude applies them every time you ask for it. Such a saved set of instructions is called a skill.